An advisor enabled on a Claude Managed Agents agent (beta) is a model that the session's primary thread can consult in the middle of a turn for strategic guidance. It is enabled in the agent's `multiagent` block, with `...` standing for the advisor model:

```
"advisor": {"type": "enabled", "model": ...}
```

Whatever the advisor recommends is delivered as thread events on the session's event stream. It does not come back as `advisor_tool_result` blocks, which are the form the Messages API uses in its responses.